**Q: From the function names, I'm guessing the commerce-agents shopping agent caches one part of its prompt and rebuilds another part on every request. Did I read that right?**

Yes. In the `shopping_agent` package of Anthropic's anthropics/commerce-agents repository, `prompt.py` splits the prompt between two builders. `build_static_system` produces the static system portion, and that portion is cached. `build_dynamic_context` produces the context that is built per request, and that context is fenced.

Both functions live in `shopping-agent/core`, the directory holding what the shopping agent's Messages API, Claude Agent SDK and Managed Agents paths agree on. A deployment uses `prompt.py` as is. What it supplies is a `StorefrontBackend` implementation and a `ShoppingAgentConfig`.